**Bedrock user asking about hands-off session compaction**

*I read that Managed Agents condenses history with zero setup. We're on bedrock-runtime. Same deal for us?*

No. Amazon Bedrock (bedrock-runtime) and Amazon Bedrock both offer compaction, the summarizing of older conversation context, through the Messages API only. You opt in there with a `compact_20260112` edit in `context_management.edits`.

Three platforms provide it in beta through both the Messages API and Managed Agents: the Claude API, Claude Platform on AWS, and Claude Models on Google Cloud (Anthropic managed). On each one, the Managed Agents model list is that platform's Messages API list with Claude Haiku 4.5 added. For an AWS team that wants the always-on version, Claude Platform on AWS is the listing that includes Managed Agents.